A spreadsheet-repair agent pairs a cheap Claude model with a frontier model that it can ask for help. After the developer lowered effort to save more, scores fell, and the logs show the stronger model is hardly ever called.

In this advisor pattern, where a cheaper executor runs the loop and consults a frontier model on hard decisions, the consult rate is the fragile variable. Lowering effort can drop a pairing from consulting on most tasks to almost none, and the pairing then scores below the executor alone.

Telling the executor to spot hard cases itself is a weak fix, because that demands the very judgment it is missing. Gating the consult well requires a cheap signal. The developer should look for one in the repair workflow, track the consult rate alongside the score, and re-check both after every effort change on the Claude API.